**Q: I want to see which plugins a Claude Tag bundle has and change them. Is there a `list` or an `add` call for that in the Anthropic TypeScript SDK?**

There is neither. The beta resource `client.beta.organization.claudeTag.bundles.plugins` has exactly two methods, `retrieve` and `update`, and both take the bundle's ID first.

```ts
const { plugins } = client.beta.organization.claudeTag.bundles;

const current = await plugins.retrieve(bundleID, { ...params });
const changed = await plugins.update(bundleID, { ...params });
```

`retrieve` reads the bundle's plugins with GET /v1/organizations/claude_tag/bundles/{bundle_id}/plugins. `update` changes them with a POST to that same path. Both calls return `BetaClaudeTagBundlePlugins`, and `params` stands for the request parameters.